Subagents in Claude Code edit files with Claude's file editing tools, yet Claude Code usually doesn't capture their edits in your session's checkpoints, the restore points that `/rewind` uses. How the subagent runs determines the outcome. A skill with `context: fork` running in the foreground has its edits restored as usual. For every other subagent, a rewind restores only the files Claude had already edited in your conversation.